Phase 1 (Mine) of Anthropic's On-Call Kit produced three kinds of output in the kit's fictional web-shop example. The first was a set of three drafted reference files for the failure classes. The second was `lessons.md`, seeded with 33 entries from the mined incidents. The third was a routing tree carrying two flagged conflicts: for example, CODEOWNERS named `@payments-core`, while the threads showed `@risk-eng` actually responding to decline spikes.